# Troubleshooting: an Agent SDK agent finds some project files but not others

**Symptom.** A Claude Agent SDK agent starts in a subfolder of a git repository, with `"project"` among its setting sources (`settingSources` in TypeScript, `setting_sources` in Python). It follows the root `CLAUDE.md` and uses the root's skills, yet the root's `.claude/settings.json` has no effect.

**Cause.** Each kind of project file has its own search range, measured from `<cwd>`. That directory is the value of the `cwd` option, or the process's current directory when `cwd` is unset.

| File | Source | Where it is found |
| :- | :- | :- |
| `settings.json`, hooks | `"project"` | `<cwd>/.claude/` |
| CLAUDE.md, `.claude/rules/*.md` | `"project"` | `<cwd>` and its parent directories |
| Skills, commands, subagents | `"project"` | `<cwd>` and every parent up to the repository root |
| `CLAUDE.local.md` | `"local"` | `<cwd>` and its parent directories |
| `.claude/settings.local.json` | `"local"` | `<cwd>/.claude/`, and it can also load from the repository's root when `<cwd>` is inside a git repository |

Project `settings.json` has no parent-directory fallback, which explains why the root copy is skipped while instructions and skills are found.

**Fix.** Set `cwd` to the repository root, or place a `settings.json` in the subfolder's own `.claude/` directory.

**Related symptom: `CLAUDE.local.md` is ignored.** That file belongs to the `"local"` source, so a list such as `["user", "project"]` leaves it out. Add `"local"`.

**Related symptom: skills in a sibling directory are missing.** A sibling is neither `<cwd>` nor a parent. Pass it through the `additionalDirectories` or `add_dirs` option, which the SDK forwards to Claude Code as `--add-dir`. With `"project"` enabled, that directory's `.claude/skills/`, `.claude/commands/`, and `.claude/agents/` folders load too.